**Q: `glab config set` dies with a read-only error when Claude Code runs it in the sandbox. Fix?**

Run it outside the sandbox. Claude Code 2.1.323 (November 12, 2026) changed two uses of `glab`, GitLab's command-line tool, to fail read-only inside the Bash sandbox:

- `glab config set` when it has neither `--global` nor `--host`
- `glab config edit --local`

The failure is the intended behavior for those two forms, and the stated remedy is to run the commands outside the Bash sandbox. For `glab config set`, the change was described only for calls that lack both flags.